Skill and plugin scanning, the malicious-content check on Claude Enterprise plans, also covers skills that a person creates with Claude. Such a skill is scanned each time it is saved. One exception applies: skills created with Claude and saved before November 13, 2026 aren't scanned. They keep working, and the next version that is saved goes through the scan.